**What should a variance-commentary skill in Claude contain?**

*I've written plenty of variance commentary by hand. Before I build a Claude skill for it, what does a sensible example actually do, step by step?*

A skill is a written procedure Claude follows for one task. An example `/variance-commentary` skill for finance teams has four steps:

1. Ask which cost center, month, and export to use.
2. Explain every variance over 10% or $10,000, citing the export row for each figure.
3. Mark open items "To confirm," and list assumptions at the end.
4. Do not send or post anything.

The 10% or $10,000 threshold comes from the original request the skill was saved from, so use your own team's threshold in that request.